`transcripts[].object_key` in a Safety Case file (Anthropic's investigation request in Enterprise Frontier Safeguards, beta) gives the location of a message's Transcript, a readable copy of the prompt and Claude's response. On Amazon S3 the key points under `transcripts/flagged/`, into a folder named for the workspace's UUID, or `default` when the messages name no workspace. That UUID is different from the `wrkspc_` ID in `workspace_id`. The key is `null` if Anthropic kept no copy, and the object can also be absent from the bucket.